"AI Fluency for small businesses" is a course on Claude Academy written for small business owners. It helps owners bring AI tools and capabilities into their business operations. The course is built around AI Fluency, meaning the ability to use AI efficiently, effectively, ethically and safely, and it opens with a 4-minute video that introduces the program, explains why the topic matters to small business owners and previews what they will learn.